**Self-hosted Claude Managed Agents: `docker compose up` quits with `required variable CMA_PG_USER is missing a value`. Fix?**

The fix depends on whether this Docker Compose stack is new. On a fresh install, add this line to the `.env` file:

```text
CMA_PG_USER=cma_server
```

Then start the stack again:

```bash
docker compose up --build -d
```

An upgrade is handled differently. If you hit the error while moving an existing self-hosted Claude Managed Agents stack to another release, don't add that line to `.env`. Anthropic provides a separate upgrade fix for a missing `CMA_PG_USER`, and that is the procedure to follow for a stack you're upgrading.